Someone who wants a nudge from Claude each weekday can ask for it in a new chat on claude.ai. This is the prompt from AI Fluency for Scientists (beta), a Claude Academy course, with the bracketed time to be filled in:

```
Set up a scheduled task that runs every weekday at [a time of day] for the next eight weeks.

Each time, remind me to do the next module of my course, AI Fluency for Scientists. Give me one short line of encouragement and this link: academy.claude.com/courses/ai-fluency-for-scientists

Send it by email if you can. If you can't, tell me where I will see it.
```

The recurring job this creates is a scheduled task.